**A pushed MCP task update matches a poll**

When a Model Context Protocol (MCP) server pushes news that an asynchronous task has finished, the client receives the whole picture. An update for a completed task can contain `taskId`, `status`, `createdAt`, `lastUpdatedAt`, `ttlMs`, `pollIntervalMs` and the final `result`, exactly as a `tasks/get` poll made at the same instant would have reported. The Tasks Extension (SEP-2663, created 2026-04-27) sets this rule for every status: each `notifications/tasks` notification holds a complete `DetailedTask` describing the task's current state.